**400 errors from Claude Opus 4.6 on Bedrock in a Rust service**

*My Rust client is just `from_env().region("us-west-2").build()`. Calls to `global.anthropic.claude-opus-4-6-v1` come back as 400. Credentials check out. What am I missing?*

Check the API version first. The latest SDK version sends `2026-10-21` by default, and Claude models numbered 4.6 or lower don't support that version on Amazon Bedrock, so such requests can return a 400 error. With the Anthropic Rust SDK on the `bedrock-runtime` endpoint, these models require the version header on the client builder:

```rust
let client = bedrock::ClientBuilder::from_env()
    .region("us-west-2")
    .default_header("anthropic-version", "bedrock-2023-05-31")
    .build()?;
```

The requirement follows the model number, not the routing prefix, so `us.anthropic.claude-opus-4-6-v1` needs the same line as the `global.` ID.